**Seven things to verify before sending a grant or RFP response**

Seven conditions must hold before a response goes out. All rows of the compliance matrix, the table tying each requirement to its answer, are complete. Page and format limits are met, and all forms are included and signed. Nothing is left of the placeholders or gap markers used to flag missing facts. The portal registration is active with tested credentials, the deadline has been confirmed, and file names and formats follow the specification. Together these make up the pre-submission check in grant-rfp-writer, a skill in Anthropic's Small Business plugin.